**Q: I assumed I could paste a document of any size into a prompt and Claude would just read it. Isn't that how it works?**

No. Prompts to Claude are subject to hard token limits, which cap how much text a prompt can hold. When you put an entire document into one prompt, a very long document simply won't fit. For material that goes beyond what a single prompt can hold, use Retrieval Augmented Generation (RAG). You preprocess the document into smaller pieces called chunks, search for the chunks that relate to the user's question, and send Claude only those. The prompt then carries a portion of the document instead of all of it.